**Under what circumstances does Anthropic actually refund Claude usage credits?**

By default, usage credits bought for a paid Claude plan (Pro, Max or Ultra) are non-refundable, apart from cases where local law requires a refund or fraud is involved. Credits you purchased directly from Anthropic are also refunded in four account situations:

- You upgrade to Team in place.
- You move your personal account to an organization.
- You close the account using the **Start fresh** option.
- The account closes at a domain claim deadline.

Credits you have already spent are never refunded, and canceling your subscription or deleting your account doesn't trigger a refund.